**I've uploaded a file and have its ID. What's the Java call that makes it show up at a path inside a new Managed Agents session?**

Files enter a Claude Managed Agents session as resources. In the Anthropic Java SDK's beta sessions API, call `addResource` on the `SessionCreateParams` builder with a `BetaManagedAgentsFileResourceParams`, which is in `com.anthropic.models.beta.sessions`. Its `fileId` names the upload, and `mountPath` sets where the file is mounted:

```java
import com.anthropic.models.beta.sessions.BetaManagedAgentsFileResourceParams;

var session = client.beta().sessions().create(SessionCreateParams.builder()
    .agent(agent.id())
    .environmentId(environment.id())
    .asyncTools(BetaManagedAgentsSessionAsyncToolsEnabledParams.builder().build())
    .addResource(BetaManagedAgentsFileResourceParams.builder()
        .fileId(file.id())
        .mountPath("/data.csv")
        .build())
    .build());
```

Here `agent` and `environment` are objects you created earlier, and `file` is the result of `client.beta().files().upload`.